**I'm pretty new to this. I added X Content Intelligence to Claude and I mostly want help drafting tweets and threads. Which part of the plugin does that, and what kinds of things should I ask for?**

The part you want is `x-content-generator`, one of the two skills included in the X Content Intelligence plugin. Its job is to generate X (Twitter) content, and it bases that content on community insights and trends. The skill's description says to use it when a user asks to "write a tweet", "create X content", "generate posts for X" or "draft a thread". Both of your goals, single tweets and threads, appear among those example requests, so wording along those lines matches what `x-content-generator` is meant for.